# Agent skills delivered through MCP

Discovering agent skills, distributing them, and consuming them through the Model Context Protocol (MCP) are the three concerns of a single working group. Ola Hungerford, Peter Alexander, and Sambhav Kothari share its leadership, and anyone looking for it on Discord goes to `#skills-over-mcp-wg`. The group's name is Skills Over MCP.